Last year a consultant built Python integrations for clients on Amazon's and Google's clouds, and each install command had a bracketed word after `anthropic`. Her new client, a ferry operator automating timetable notices, reaches Claude through Microsoft Foundry. She has spent ten minutes guessing which bracketed word to type.

None is needed. The Anthropic Python SDK ships Microsoft Foundry support in its base package, so this command is enough:

```bash
pip install anthropic
```

Her habit comes from the other platforms, which are installed through pip extras: `anthropic[bedrock]` for Amazon Bedrock, `anthropic[aws]` for Claude Platform on AWS, `anthropic[vertex]` for Claude Models on Google Cloud (Google managed) and `anthropic[google_cloud]` for Claude Models on Google Cloud (Anthropic managed). For the ferry operator, she installs the plain package on Python 3.10 or later.